Replacing an unacceptable final answer in the Claude Agent SDK (Python) is a job for application code. After the loop finishes, pass `ResultMessage.result` to a plain function and override the text if the function rejects it. Anyone migrating an `@output_guardrail` from the OpenAI Agents SDK may look for a hook that does this, and none fits cleanly. One hook does run once the response is complete, yet it leaves the output unchanged: `Stop`.